**I exported `ANTHROPIC_BEDROCK_BASE_URL` in the Claude apps gateway's container, so Bedrock traffic goes to my custom URL now, correct?**

It doesn't. The Claude apps gateway doesn't read that variable, and it logs this warning:

```
ANTHROPIC_BEDROCK_BASE_URL is set in the gateway's environment, but the gateway does not read it
```

The same holds for `ANTHROPIC_VERTEX_BASE_URL` and `ANTHROPIC_FOUNDRY_BASE_URL`. Model requests to that provider's upstreams that have no `base_url` go to the provider's default endpoint.

To use the variable's URL, copy it into the `base_url` key of each upstream that the warning names. If you don't need the URL, remove the variable.